**I accepted the default results folder when I set up remote control for Claude Science. Can I change it now?**

Yes. Run this command on the connected machine, replacing `/path/to/folder` with the folder you want:

```bash
~/.local/bin/claude update && ~/.local/bin/claude remote-control --only-plugins claude-science --config claude-science.work_folder=/path/to/folder
```

If the machine is currently connected in an open terminal, press Ctrl+C there first. Use a new or empty folder outside your data folders. The change works only with the sandbox on, meaning the restriction on which files and sites code can reach. Reports and exports stay in `~/claude-science`, as do copies of finished files on Linux.